`client.beta.messages.thread({...})` in the TypeScript SDK `@anthropic-ai/sdk` (1.2.0 or later) returns a helper for a message thread, a beta Claude Messages API feature that stores the conversation on the server for a short time. It takes an object with settings such as `model`, `max_tokens` and `system`. Each turn is then sent with `await thread.send(...)`.

```typescript
import Anthropic from "@anthropic-ai/sdk";

const client = new Anthropic();
const thread = client.beta.messages.thread({
  model: "claude-opus-5-6",
  max_tokens: 16000,
  system: "You are a support agent for Acme. Keep replies short.",
});
await thread.send({ role: "user", content: "Hi! I have a question about an order." });
const reply = await thread.send({ role: "user", content: "How long does standard shipping take?" });
```